An eighth-grade teacher has students who stall on linear functions, others who stall on solving equations, and a geometry unit coming next. He wants to know which picture to offer students working below grade level for each topic.

Anthropic's `k12-lesson-differentiation` skill includes a math reference that pairs concept types with a primary visual model, since rule R4 accepts visual organizers matched to the mathematical concept. Proportional relationships and linear functions are paired with a table of values or a coordinate graph. Algebraic structure and equation reasoning are paired with an equation balance model or a variable representation. Geometric relationships are paired with a labeled diagram with annotated parts.

When Claude differentiates his equation lesson under these instructions, the table points it to the balance model or variable representation as the organizer, a support for thinking that does not reveal the answer.